"I want a ticket to open by itself whenever there's something to review," says the support manager at a company that makes event-planning software. Her team resells Claude to venues from a Google Cloud project using Enterprise Frontier Safeguards (EFS), which is in beta (Preview on Google Cloud) and stores retained data in the team's own bucket. An engineer has already set up Pub/Sub notifications on that bucket so that the team hears about each Safety Case and Safety Notice.

That covers half the path. With notifications in place, any file that is added or updated under `review-cases/` or `review-notices/` produces a message on the `efs-cases` topic. Getting an alert out of those messages takes one more piece: a Pub/Sub subscription created for the ticketing tool. A subscription for an on-call tool works the same way if the team prefers to be paged.